**How do I see all the workload identity federation rules set up in my Anthropic organization through the API?**

Send a GET request to `/v1/organizations/federation_rules`. This is the List Federation Rules endpoint of the Claude API, part of the beta organization API, and it returns the federation rules in your organization. The full URL is `https://api.anthropic.com/v1/organizations/federation_rules`.

Two things can surprise you on a first call. The endpoint needs an OAuth access token with the `org:admin` scope and does not accept Admin API keys. Archived rules are also omitted unless you add `include_archived=true`. Results come back in pages of 20 by default.